An in-house lawyer at an energy utility has just installed the Regulatory Legal plugin for Claude. She has unsubscribed from alert services before because they reported every minor notice, and she wonders how to tell this tool what she follows and what she considers important.

Her starting point is the `cold-start-interview` skill, which is meant for use on a fresh install. The interview does three things. It builds her watchlist, it indexes her policy library, and it learns her materiality threshold, the bar that a development must clear to be worth reporting. The purpose is that the plugin's monitor surfaces signal instead of noise: its scheduled agent, `reg-change-monitor`, filters its digest by that materiality threshold. If she later wants to change a single setting, the plugin's `customize` skill does that without repeating the whole interview.